**Ticket thread: giving a Python script its key and region on Claude Platform on AWS**

**Request (Hana):** My local Python script should call Claude Platform on AWS with an API key instead of SigV4 request signing. Where do the key and region go?

**Reply (platform team):** First, get the right kind of key. A first-party key from the standard Claude Console at platform.claude.com won't work on this endpoint. In the AWS Console, go to **Claude Platform on AWS → API keys**, click **Generate a key**, and copy it.

The environment route uses three variables:

```bash
export ANTHROPIC_AWS_WORKSPACE_ID='wrkspc_01AbCdEf23GhIj'
export AWS_REGION='us-west-2'   # the workspace's region
export ANTHROPIC_AWS_API_KEY='<key from the AWS Console>'
```

The region and key can instead be passed when the client is created:

```python
from anthropic import AnthropicAWS

client = AnthropicAWS(api_key="<key from the AWS Console>", aws_region="us-west-2")
```

**Follow-up (Hana):** Colleagues will copy this in other languages.

**Reply:** TypeScript and PHP spell the options `apiKey` and `awsRegion`. Go uses `APIKey` and `AWSRegion`. Java has `.apiKey()` and `.region()`. C# sets `AwsClientOptions.ApiKey` and `AwsClientOptions.AwsRegion`. Rust pairs `Auth::ApiKey` with `.region()`.

**Before closing:** A key doesn't replace IAM permissions. Each principal using one needs the same actions as a SigV4 caller, which are `aws-external-anthropic:CreateInference` on the workspace, `sts:GetWebIdentityToken` and `sts:TagGetWebIdentityToken`. We also grant `aws-external-anthropic:CallWithBearerToken` to the principals that should be allowed to authenticate with an API key, so send us the names.